Editors at a pub quiz company want to check why the model marked a contestant's answer as acceptable. Their developer turned on thinking for `claude-sonnet-4-6` through the OpenAI SDK and searched the returned object for the reasoning, without success. As a stopgap, he now asks the model to explain itself in a second call.

Nothing is misconfigured. Anthropic's OpenAI SDK compatibility layer, which lets OpenAI client code test Claude models, does not put Claude's thinking in its responses. Thinking is the reasoning that a model does before its answer. The native Claude API is the place to get it, because it can return summarized thinking. A review screen for the editors should therefore be built on the native API. That choice also matches the layer's purpose: it exists primarily for testing and comparing model capabilities, and is not considered production-ready for most use cases.